**The release archive wouldn't extract**

You have already adjusted the new `.env` for a self-hosted Claude Managed Agents upgrade on Docker Compose, and an extraction error means preparation has to be repeated. Put those adjustments somewhere safe first, along with any in the new `compose.config.yaml`, because preparing a release overwrites both files every time it runs. Next, deal with the cause of the error. Then, without switching terminals, run all of the preparation commands from the top. This full rerun is the response when the failing command is `tar`.